The compaction error-details objects of the Claude Messages API are nine types whose names begin with `Compaction` and end with `ErrorDetails`. Each has an `error_code` field set to one fixed string. For example, `CompactionBlockAmbiguousErrorDetails` carries `"compaction_block_ambiguous"` and `CompactionUnavailableErrorDetails` carries `"compaction_unavailable"`. The complete list of codes is:

```text
compaction_block_ambiguous
compaction_block_misplaced
compaction_content_mismatch
compaction_incomplete_turn
compaction_nothing_to_summarize
compaction_signature_invalid
compaction_too_many_tool_references
compaction_tool_changes_mismatch
compaction_unavailable
```